A private equity team deciding which holdings to sell wants a short list of companies, each with its internal rate of return (IRR), its money-on-invested-capital (MOIC), and a valuation range drawn from current market multiples. Claude, connected to the firm's Databricks workspace, might deliver that summary at the end of a multi-step workflow. In an example firm, the figures come from Genie SQL queries and from custom Unity Catalog functions such as `calculate_normalized_ebitda()` and `compute_portfolio_irr()`, which that firm defined itself. This use case of the Databricks integration is called portfolio exit readiness analysis.